**Claude Security GitHub Action: optional inputs**

The Claude Security GitHub Action, which runs the Claude Security plugin for Claude Code in CI, accepts optional inputs that the sample pull request workflow leaves commented out. `change_scan_effort: high` searches harder, at a higher cost. `scan_drafts: "true"` also scans draft pull requests. `model` picks the model, with `opus` as the example. `fast_mode: "true"` gives faster scans at a higher price. Uncommented, they sit under the scan step's `with:` key:

```yaml
change_scan_effort: high
scan_drafts: "true"
model: opus
fast_mode: "true"
```